Covering for a colleague on leave, a junior buyer opens the tracking record for a black oxide quote round and needs to read it quickly.

In the Claude for Manufacturing plugin's supplier-quote-request skill, every event entry in the `## Sourcing events` block has the same layout. A line under the heading gives Trigger, Breaks, Due and Status, and a table follows with seven columns:

```
### SRC-2026-10-14-PN-4471-B-BO — black oxide, PN-4471-B Rev 2 (Fairview)
Trigger: quote EH-RFQ-0912 line 1 | Breaks: 50, 200 each | Due: 2026-10-28 | Status: open
| Supplier | Approval | Drafted | Sent (per buyer) | Due | Response | Chased |
|---|---|---|---|---|---|---|
| VEND-5141 Example Metalworks | not confirmed approved | 2026-10-14 | 2026-10-14 | 2026-10-28 | none | - |
```

The columns are Supplier, Approval, Drafted, Sent (per buyer), Due, Response and Chased. The sent column says "per buyer" because a send is recorded only on the buyer's word. This row tells her the supplier has not responded and has not been chased.